Automatic pause is an option of risk detection in self-hosted Claude Managed Agents. With it turned on, the server pauses an agent when a check finds three or more high-risk sessions in 24 hours. The agent then stays paused until an administrator resumes it. Pausing can also be manual: you can pause a flagged agent yourself.